A crop-spraying advisor calls a wind-forecast tool whenever a farmer asks about tomorrow's conditions. Its developer, now letting the Claude API retain the chat between requests, is unsure what goes first in the request that returns the forecast: Claude's tool call, or the tool's output.

The output goes first. With message threads (a beta Messages API feature, header `message-threads-2026-08-12`), the server already holds Claude's previous response, including its `tool_use` block. A continue request usually begins with a `user` message, which here contains the `tool_result` blocks answering that `tool_use`; on an ordinary turn it would be the farmer's next question.

Stateless code sends Claude's earlier response along with the results, but a continue request that starts with that response returns an error, because a message the thread already has must never be sent again. The advisor should still record Claude's replies locally, since a replay of the full conversation needs them.